**Runbook note: rollout order for risk detection email on self-hosted Claude Managed Agents**

This note records the order in which our team enables alerts on self-hosted Claude Managed Agents. A team without the product starts one step earlier, by asking its Anthropic account team for access.

**Upgrade before configuring.** Email setup depends on a release that includes risk detection, and every server has to be upgraded first. On Docker Compose, an upgrade has an extra chore if we mount a `ca.pem` file to trust our own certificate authority. Copy `ca.pem` over and repeat the `docker-compose.yml` edits before starting the new stack, including the mount in the `cma-server` service's own `volumes:` list if the service has one.

**Configure email before enabling the feature.** Risk detection mails us when it pauses an agent and when its daily check turns up new high-risk sessions. We connect the server to SMTP once, and only afterward turn risk detection on for our agents.

**Choose restart times with care.** Mail settings are applied by restarting the server. A restart causes any check in progress to fail, which matters for later changes, such as editing the recipient list once daily checks are active.

**Verify two things.** First, run the `check-mail` subcommand of the server binary for each recipient. Its arguments take this form:

```bash
cma-server check-mail -config /etc/cma-server/config.yaml -to user@example.com
```

It reports whether the SMTP server accepted the test email. Second, find `risk detection digest email: on` in the startup log, which shows that the servers picked up the settings.